**`GH_TOKEN`, `gh auth login` tokens and personal access tokens on a runner host**

These are forms a broadly scoped GitHub credential can take on the host of a Claude Code self-hosted runner (public beta, Team and Enterprise plans). Claude can use any GitHub credential a session is able to read, with all the access it grants, so keep them out of anything sessions can read. With Anthropic-managed git, such a credential lets Claude reach GitHub directly instead of going through the managed path. Without Anthropic-managed git, a clone credential may remain in the image provided it is tightly scoped.